A data engineer named Rui notices that some of his long coding sessions cost more than others. He suspects that earlier parts of the conversation are being cached again instead of reused, and he wants numbers.

The `/cost` command in Claude Code reports them. Claude Code 2.1.251 (August 28, 2026) added a per-session prompt-cache line to `/cost`. It shows four things: the hit ratio, the misses, the tokens re-cached, and whether the cache is warm or cold. Rui types `/cost` during a session and compares those values after different kinds of work.

He also has a script that fills his status line. The same release added a matching `prompt_cache` object for status line scripts, so his script can read that object and keep the cache figures on screen without his running `/cost` each time.